# Migration checklist: sending an MCP server's schema as a strict tool

Strict tool use on the Claude API means setting `strict: true` on a tool so that its input follows the tool's JSON Schema. It shares its grammar pipeline and its schema limitations with JSON outputs, the other form of structured outputs. A schema taken from an MCP server has to meet those limitations before you send it. Some rules and limits differ on Claude 5.5 and earlier models.

1. **Strip nonstandard keywords yourself.** For JSON outputs, the Python and TypeScript SDK helpers relocate keywords that aren't part of JSON Schema into `description`. Strict tools keep such keywords, as raw schemas do, so removing them is your job.

2. **Rewrite `nullable`.** A simple field becomes a type list such as `"type": ["string", "null"]`. A field that has `enum`, `const` or `allOf` becomes one branch of an `anyOf`, paired with a null branch:

   ```json
   { "anyOf": [{ "const": "draft" }, { "type": "null" }] }
   ```

3. **Note where tolerated keywords sit.** The keyword `example` and Pydantic's `ge`, `gt`, `le`, `lt`, `multiple_of`, `max_digits` and `decimal_places` depend on position. On an object, or beside `anyOf` or `$ref`, each one causes a 400 error. In any other place the API lets it through unenforced. Recheck after step 2, because that rewrite can leave one of them next to a new `anyOf`.

4. **Flatten recursion.** A schema that recurses through `$defs` or `definitions` gets a 400 error. A root reference, `"$ref": "#"`, outside those keywords is accepted, yet recursive schemas remain unsupported. Model a tree as a flat array whose items each name their parent.